**Handing one step to an outside model**

A harness running Claude Fable 5.1 on the Claude API wants a model from another provider to draft one reply, without sacrificing the reasoning already stored in `thinking` blocks. That works if the harness changes nothing earlier and adds the reply at the end as an ordinary assistant message, meaning `text` and `tool_use` content without any `thinking` block. Both the older reasoning and whatever Claude Fable 5.1 thinks afterward remain usable. This is how preserved thinking treats turns from a non-Claude model.